Lena runs a weekly study group for coworkers and wants to sketch, before anyone writes code, which piece of their practice chatbot does what. The group is following the Model Context Protocol (MCP) project in the Claude Academy course "Claude with Amazon Bedrock", a command-line chatbot for chatting with a set of documents.

Her sketch needs three main components:

- **The MCP client** handles user interaction and the chat interface.
- **The MCP server** provides tools for document operations.
- **Document storage** is an in-memory collection of various file types.

With that division, the group knows that work on the chat experience belongs to the client, while reading and updating documents belongs to the server's tools. Lena also notes that having client and server in one codebase is purely educational, since real-world projects typically implement only one of them.